Diego needs to estimate what shareholders and lenders each require from a company that has no bonds outstanding.

The valuation reference in the initiating-coverage skill of Anthropic's financial-services repository gives both inputs to the weighted average cost of capital:

```
Cost of Equity = Risk-Free Rate + Beta × Equity Risk Premium
Cost of Debt = Risk-Free Rate + Credit Spread
```

The first line is CAPM. The risk-free rate is the 10-year Treasury yield. Beta comes from a regression of stock returns against the market, or a comparable beta can be used. The equity risk premium has a historical average of about 5-6%, according to the reference.

Cost of debt uses the company's current borrowing rate or the rate implied from its bonds. With no bonds outstanding, Diego adjusts for the company's credit rating.